# Tutorial: a retail shelf audit across two conversation turns

A merchandising app needs to check store shelves against a reference layout. Vision on the Claude API, a stable feature, suits the job because one request may carry several pictures, and Claude Opus 5.6 reasons about them together. The same ability covers spotting differences and reading an ordered series, such as the pages of a document.

**Turn one.** With the Python SDK, put a short text label before every picture so that the prompt, and any later question, can point to each one by name. The two data variables must hold base64-encoded PNG strings.

```python
client = anthropic.Anthropic()
message = client.messages.create(
    model="claude-opus-5-6",
    max_tokens=1024,
    messages=[{
        "role": "user",
        "content": [
            {"type": "text", "text": "Image 1:"},
            {"type": "image", "source": {"type": "base64", "media_type": "image/png", "data": image1_data}},
            {"type": "text", "text": "Image 2:"},
            {"type": "image", "source": {"type": "base64", "media_type": "image/png", "data": image2_data}},
            {"type": "text", "text": "How are these images different?"},
        ],
    }],
)
```

**Turn two.** A third shelf photo arrives later. It goes into a new `user` turn built exactly like the first, continuing the numbering:

```python
next_turn = {
    "role": "user",
    "content": [
        {"type": "text", "text": "Image 3:"},
        {"type": "image", "source": {"type": "base64", "media_type": "image/png", "data": image3_data}},
        {"type": "text", "text": "Is Image 3 closer to Image 1 or Image 2?"},
    ],
}
```

The new turn does not repeat the first two photos. Every request resends the full conversation history, so Claude Opus 5.6 still has access to all pictures from previous turns, and the labels give the question something precise to refer to.